Skiers message a resort concierge bot from the chairlift, and some follow-ups fail with errors the developer has been showing to guests. The bot sends only new messages, relying on message threads, a Messages API beta (`message-threads-2026-08-12`) that holds the conversation server-side.

Three error codes on a continue request are recoverable: `thread_not_found`, `thread_already_continued` and `thread_continue_in_flight`. Each means the app should replay, sending the whole conversation from its own copy with `thread={"type": "create"}`. In Python with `claude-opus-5-6`:

```python
except anthropic.APIStatusError as e:
    code = error_code(e)  # reads error.details.error_code from the body
    if code == "thread_unsupported_request" or (code == "thread_not_found" and replayed):
        threaded = False
    elif code not in ("thread_not_found", "thread_already_continued", "thread_continue_in_flight"):
        raise
```

When none of the branches fires, execution moves on to the replay. The exception is `thread_not_found` while `replayed` is true, meaning the last reply itself came from a replay. Then threading is switched off for that conversation.